To find out which set of memory instructions applies to a Claude account, open Settings and check the labels. If Memory appears in Settings > Capabilities, or the updated Settings layout shows a setting called "Generate memory from chat history", the account is on the legacy memory experience. An account that shows Settings > Memory, or "Generate memory from chats" in Settings > Your Claude in the updated layout, is on the new memory experience.